**New chats fail for one department only**

At a logistics company, the warehouse planners report that every new chat in Claude Desktop fails, while the data team has no trouble. The company runs Claude Desktop on third-party (3P) through a gateway, and the administrator recently changed the model that everyone starts on. The gateway lists that model for all staff but allows only the data team to use it.

The cause is the `defaultModel` value, the key in Claude Desktop 20.24353.0 or later that sets the default model when `inferenceModels` is unset. If a gateway lists the model but refuses it to a user, that user's new sessions fail until the user picks another model. The planners can get working again by choosing a different model in the picker. The lasting fix is for the administrator to set `defaultModel` to a model that every user may use.